A knitting-pattern assistant on Claude Opus 5.5 keeps losing its earlier reasoning mid-chat, and its developer has a weekend branch that changes the prompt template, the tool loader and the history trimmer together. If results improve, she will not know which change helped. If answers get worse, she must undo all three.

The loss comes from preserved thinking on the Claude API. Each `thinking` block's `signature` records the `system` prompt, the `tools` and every message before it, so editing any of those invalidates later blocks. The migration workflow fixes such breaks one cause at a time. She splits the branch into three diffs, one per cause, then measures each and keeps or reverts it. A single-cause diff reverts cleanly, and any measured improvement belongs to exactly one change.